**Q: What exactly does the Claude Messages API look at to decide that a tool call can receive a second result later on?**

It looks at the `status` of the call's first `tool_result` block. The field has three values, `running`, `completed` and `failed`, and only `running` makes the call async, meaning that it's still in progress and accepts more results (late results). The other two end the call.

Leaving `status` out ends it as well. A first result with no `status` is a final result whatever its `content` says, so text such as "job queued" keeps nothing open, and the call accepts no late results. To keep it open, send this first:

```json
{ "type": "tool_result", "tool_use_id": "toolu_01", "status": "running", "content": "Migration job-88 is still running." }
```

The request must also declare the wait tool (`wait_20261101`) in `tools`.